**Q: My understanding is that "crypto agility" means building systems so you can change algorithms without redoing everything. Is that right, and is there a reference on getting there?**

That's correct. Crypto agility refers to systems that can swap cryptographic algorithms without major rework, and NIST has a paper on crypto agility covering how to approach the transition to such systems. Anthropic Cybersecurity Lead Michael Moore pointed readers to that paper in his December 18, 2026 article "Seven security projects for defenders to start now," where he called the approach a good idea. He brought it up in his advice on accelerating the move to post-quantum cryptography, alongside recommendations to inventory your cryptography and to ask vendors for their migration timelines.